A neighborhood business directory pulls details from shop descriptions, and two fields always return as `{}`: opening hours and parking options. Rewording the prompt hasn't changed anything. Both were declared as objects with no keys spelled out.

With structured outputs on the Claude API, where `claude-opus-5-6` follows a JSON schema, an empty object calls for a schema change. Which change depends on whether the keys are known. Weekdays are known, so the hours object should list `monday` through `sunday`. Parking options vary by shop, so an array fits better, with each item shaped like this:

```python
{
    "type": "object",
    "properties": {"option": {"type": "string"}, "detail": {"type": "string"}},
    "required": ["option", "detail"],
    "additionalProperties": False,
}
```

The unknown key becomes the value of `option`, and the directory can rebuild a dictionary from the array afterward.